Artemis's Claude-powered security agents build a living model of each customer's environment instead of applying generic rules, according to Anthropic's case study on the startup. The model covers every entity, asset, behavioral baseline and cross-source relationship. When a new event arrives, Artemis evaluates it against the full context of the user, the system and the organization, and not only against a static set of rules.